**How to run a weekly outside counsel check-in with `/oc-status`**

`/oc-status` is a skill in the litigation-legal plugin of Anthropic's claude-for-legal repository. It drafts status-request emails to outside counsel for matters in the plugin's portfolio log.

1. **Set a reminder.** The skill is designed to run weekly, but automated scheduling needs a scheduled-tasks integration that the plugin does not bundle. The skill suggests a recurring reminder, such as Monday morning on your calendar, to invoke:

```
/litigation-legal:oc-status
```

2. **Open the run summary.** Once all matters are processed, the skill writes this file:

```
~/.claude/plugins/config/claude-for-legal/litigation-legal/oc-status/[YYYY-MM-DD]/_summary.md
```

It reports how many matters were processed, how many drafts were created, and whether Gmail drafts were created or skipped, with the reason.

3. **Find the drafts.** If the Gmail draft-creation MCP (the Gmail integration, set up as an MCP server in your environment) is authenticated, each matter has a Gmail draft in your Drafts folder with `to`, `from`, `subject` and `body` filled in, waiting for you to review and send Monday morning. If that MCP is unavailable or fails, you get markdown drafts only, and the skill tells you so.

4. **Remove the send gate.** Every markdown draft carries a closing review note, the send gate, placed right under the body and above the run metadata. Strip it before sending.

5. **Log what comes back.** The skill reads each matter's `history.md` file for context and leaves it unchanged. When a reply from outside counsel surfaces new events, record them with `/matter-update [slug]`, where the slug is the matter's short identifier.